When its primary model is unavailable, a logistics dispatch assistant falls back from Claude Fable 5.1 to Claude Opus 5. Its developer expected the fallback call to be rejected and wants to know whether stored history gets damaged.

This move is a downgrade: the receiving model cannot read the `thinking` blocks (saved reasoning) that the earlier model wrote. Neither Claude Opus 5 nor Claude Fable 5 reads blocks from Claude Fable 5.1. As of 2026-09-03, the Claude API lets such a request succeed. It leaves the unreadable blocks out of that one call and does not bill the dropped tokens.

The loss is limited to the reasoning, for that request only. The API never edits the `messages` array, so the blocks remain in the dispatcher's history, and the developer can send the history to the fallback model without stripping anything.